A grant-budget checker for nonprofits is about to move Claude Opus 5.6 to `xhigh` effort so that it digs deeper into tangled cost tables. Its developer left the output cap where it was and wonders whether anything else should change.

The cap should. Under adaptive thinking, Claude chooses how long to reason on each request, and effort sets how readily and deeply it does so. At `high` effort and above, meaning `high`, `xhigh` and `max`, Claude is more likely to use all of `max_tokens`. At `max`, nothing except `max_tokens` limits the length of thinking. The fix is to leave room in that limit when raising effort. This Python call sets it to 16000:

```python
client = anthropic.Anthropic()

response = client.messages.create(
    model="claude-opus-5-6",
    max_tokens=16000,
    thinking={"type": "adaptive"},
    messages=[{"role": "user", "content": "Check these indirect cost allocations."}],
)
```